Active supervision and validation are what it takes to use AI effectively, and the need is especially strong when the work is high-stakes. This finding sits beside a second one: AI has become a constant collaborator. Both points are described as what the research shows in Anthropic's 2026 Agentic Coding Trends Report, which looks at software development done with AI agents that write code.